**Getting the binary at `target/release/weather`**

Claude for Desktop starts the Rust Model Context Protocol (MCP) weather server by running a compiled binary, so the project has to be built before it can be tested there. For the server in the 2026-07-28 MCP tutorial, that binary ends up at `target/release/weather`; a Windows configuration refers to it as `weather.exe`. The command that produces it is Cargo's release build:

```bash
cargo build --release
```